`slack_channel_enabled` is the error code that the Claude Tag API (beta, Claude Enterprise only) returns with a `400` when a channel removal request finds Claude on in that Slack channel. It doesn't matter whether Claude is on through the channel's own setting or through an inherited one: nothing is removed. The remedy is to turn Claude off on the channel itself and not on its workspace. Organizations with a restricted compliance configuration are the exception, because their requests remove a channel even with Claude on.